# Memo to a new teammate: the cloud's name does not tell you which web search you get

You asked whether Claude's web search tool "works on Google Cloud and Foundry." Both names cover two offerings, so ask who manages or hosts the deployment before answering.

Start with the tool versions. `web_search_20250305` is basic web search. `web_search_20260209` and later versions add dynamic filtering, in which Claude writes and runs code that filters results before they reach the context window. Dynamic filtering is available with Claude 4.6 and later models and Claude Mythos Preview.

**Google Cloud.** Claude Models on Google Cloud (Anthropic managed) belongs to the same group as the Claude API and Claude Platform on AWS. All three offer web search on all models, through the Messages API and through Managed Agents. Claude Models on Google Cloud (Google managed) offers it in the Messages API on all models, but only as `web_search_20250305`, so dynamic filtering is absent there.

**Microsoft Foundry.** Hosted on Azure, Foundry has the same limit: the Messages API supports only the basic `web_search_20250305` tool, without dynamic filtering. The availability listing for Foundry hosted on Anthropic shows the Messages API as available on all models and carries no such note.

One consequence of the newer versions deserves a place in your notes. Because they use dynamic filtering, `web_search_20260209` and later are not eligible by default for Legacy ZDR, EFS ZDR (ZDR stands for zero data retention) or HIPAA readiness. Dynamic filtering can be switched off with one setting on the tool:

```json
"allowed_callers": ["direct"]
```